Adding a typing rule to a running code review without reprocessing cached history takes two things in Python with the Anthropic SDK: leave `system` as it was, and append the rule after the latest `user` turn. In this call to Claude Opus 5.6, `history` holds the earlier turns and ends in a user turn. The appended entry is a mid-conversation system message, and the top-level `cache_control` field switches on automatic prompt caching, which applies once the prompt reaches the minimum cacheable length.

```python
response = client.messages.create(
    model="claude-opus-5-6",
    max_tokens=1024,
    cache_control={"type": "ephemeral"},
    system="You are a code review assistant. Be concise.",
    messages=history + [
        {
            "role": "system",
            "content": "From now on, every suggestion must include explicit type annotations.",
        }
    ],
)
```